"Which cleanup tasks can I cross off?" asks the engineer behind a bakery wholesaler's ordering assistant. He had dropped one letter from a hostname and has since deployed the fix. Nothing he did touched any other connection in the company.

For a Claude Enterprise MCP tunnel with a corrected domain or ID, one revocation step is unconditional: an Owner (Owner or Primary Owner) revokes each setup token obtained for the correct tunnel, unless it is already revoked, and Helm users delete any `tunnel-setup` Secret. Two steps are conditional: comparing certificate authority (CA) fingerprints and revoking credentials on the wrong tunnel. They are skipped unless another tunnel is involved, meaning the install or an added host used its ID or tokens, setup ran for it, or it lists the CA. He skips both.

Research preview tunnels follow these rules only on release 3.0.0 or later.